Yusuf handed Cowork a long job reorganizing research notes and let it work without approving each step. The result had gaps, and he used to expand step after step to find out where Claude had been stopped.

Claude Desktop v6.28899.2 (2026-11-19) improved how Cowork shows steps that Auto mode stops. The collapsed step now says "Blocked", so it is visible without being opened. The line above a group of steps counts the blocked ones, and a blocked file or agent step opens to show why. Yusuf can scan the lines above each group for a count, find the steps marked "Blocked", and open the file or agent steps among them to read the reason that Auto mode stopped them.